**Configured single sign-on is not enough to claim a domain**

An admin who has configured single sign-on for Claude Enterprise but not yet enforced it has met only part of one requirement. Enforcement is needed, and so are three other things: a verified domain, a restriction on creating organizations on that domain, and live JIT or SCIM provisioning. With all four in place, the admin is ready for domain claiming, the step after verification that routes sign-ins using the company's email addresses into the organization.